**Streaming agent outputs to disk with the Python SDK?**

*Self-hosted Claude Managed Agents. I have a session ID and want the output files written locally. Which calls?*

Use `client.beta.files.list` scoped to the session, then the streaming download, with both betas on each call:

```python
client = Anthropic()
session_id = os.environ["SESSION_ID"]
betas = ["managed-agents-2026-04-01", "self-hosted-files-2026-12-09"]

for file in client.beta.files.list(scope_id=session_id, betas=betas):
    if file.downloadable:
        with client.beta.files.with_streaming_response.download(
            file.id, betas=betas
        ) as content:
            content.stream_to_file(file.id)
        print(f"Saved {file.filename} as {file.id}")
```

The `downloadable` check skips your own uploads, and saving by ID handles repeated names. Point the client at your server, and run this after waiting for the `session.files_synced` event (in preview) and checking `session.error` events.